The `beta()` accessor on `Client` leads to the beta Messages interface of the Claude API Rust SDK (the `anthropic` crate, itself in beta). A request sent with `client.beta().messages()` is built from the types in `anthropic::types::beta::messages`, whereas `client.messages()` serves ordinary requests. The beta header still has to be added with `add_beta()`.

```rust
use anthropic::types::beta::messages::{BetaFallbacksParam, BetaMessageParam, MessageCreateParams};

let client = anthropic::Client::from_env()?;
let params = MessageCreateParams::new("claude-opus-5-6", [BetaMessageParam::user("Name three rivers.")], 16000)
    .add_beta("server-side-fallback-2026-07-01")
    .fallbacks(BetaFallbacksParam::Default);
let message = client.beta().messages().create(params).await?;
```